Teams that want scheduling configuration reviewed like source code can describe it in a repository file and sync it with `ant apply` (`ant` CLI 1.30.0 or later). The Claude Managed Agents resource involved is the scheduled deployment, which is set up through its deployment fields. In CI there is a risk to guard against: when a run's `claude-lock.json` never lands on the default branch, the following run creates the new resources a second time, scheduled deployments among them. If that first run also updated a resource, the following run refuses to apply.